Leo maintains his company's build pipeline, where a nightly job runs Claude Code with an API key created in the Claude Console. He notices that the job ignores every rule the company set in claude.ai Admin Settings, although both accounts carry the company's name.

Server-managed settings, the Claude Code policy of a Claude for Teams or Claude for Enterprise organization, go only to accounts inside that organization. Anyone who authenticates with a different organization gets nothing, and a Console API key counts as different: it belongs to the Console organization where it was created.

Leo has two fixes. He can run `claude setup-token`, authorize the token for the Team or Enterprise organization, set it as `CLAUDE_CODE_OAUTH_TOKEN`, and remove credentials that take precedence, such as `ANTHROPIC_API_KEY`; this doesn't work with `--bare`, which ignores that variable. Or he can deploy a managed settings file to the build machine.